Scheduled jobs and interactive requests blend into one total when Claude usage is grouped by model alone, which hides the split that batch processing depends on. To see work that already batches, the profile is regrouped on the `service_tier` dimension. To make scheduled spikes visible, it is pulled again with a finer `time_bucket_width`. Neither setting decides whether a result can be delayed; the person who owns the application answers that for the traffic left over.